**Q: Our engineering director wants commits, PRs and lines changed per developer through Claude Code. Where would I find those numbers?**

Call List User Activity (`GET /v1/organizations/analytics/users`), a beta Claude API endpoint, and read `claude_code_metrics.core_metrics` on each row. Your organization needs a Claude Enterprise plan and an API key with the `read:analytics` scope. The object holds these fields:

- `commit_count` is the number of commits made via Claude Code.
- `pull_request_count` is the number of pull requests created via Claude Code.
- `lines_of_code` contains `added_count` and `removed_count`.
- `distinct_session_count` is the number of distinct Claude Code sessions.
- `artifacts_created_count` is the number of artifacts created in Claude Code sessions.

To rank developers, pass a value such as `order_by=claude_code_metrics.core_metrics.commit_count`. Sorting by a metric defaults to descending order.